**`http_client=` in `anthropic` 1.x rejects old `httpx` clients**

The `http_client=` argument lets a caller supply the HTTP client used by the `anthropic` Python SDK for the Claude API. In version 1.x, a client from the old `httpx` package makes construction raise `TypeError`; the client has to come from `httpx2`, the maintained fork that 1.x uses.

```python
import httpx
import httpx2
from anthropic import Anthropic

Anthropic(http_client=httpx2.Client())  # accepted
Anthropic(http_client=httpx.Client())   # raises TypeError
```